# Decision guide: where to look at OAuth state in the MCP Inspector

The MCP Inspector has a web client, a terminal interface (TUI) and a command-line client (CLI), which share OAuth tokens on disk, and there is also the `mcpdo` command. Each one reveals a different part of a login to a remote MCP server. A token's *claims* are the statements encoded inside it, such as who issued it and when it expires.

| What you want to learn | Where to look |
| - | - |
| Authorization status, client registration type, client ID, granted scopes, access token | Web Connection Info panel, or TUI **Auth** tab (`a`) |
| Issuer, audience, subject, scopes, issued-at and expiry of the access token | TUI **Auth** tab |
| Decoded claims without the token on screen | `mcpdo auth/show <url>` |
| Which servers have auth stored on disk | CLI `--list-stored-auth` |

**Working in a browser:** Connection Info gives you the five basic fields, including the access token itself.

**Working in a terminal interactively:** press `a` in the TUI. The **Auth** tab repeats those five fields and adds the decoded claims, with issued-at and expiry expressed relative to now. The TUI decodes the claims without verifying them, so they tell you what the token says and do not prove that it is valid.

**Wanting claims only:** `mcpdo auth/show <url>` prints the decoded access-token claims for that server and never outputs the token.

**Taking inventory:** `--list-stored-auth` prints `{ oauthStatePath, storedServerUrls }` and exits without connecting. If the stored login needs replacing, the CLI's `--relogin` flag (HTTP/SSE only) revokes it, discards it and starts over; `--no-revoke` skips the revocation.